**Q: How does the claude-for-legal vendor review decide who has to sign off on a contract?**

Step 5 of Anthropic's claude-for-legal vendor-agreement-review skill handles escalation routing. Claude checks the team's escalation matrix in `~/.claude/plugins/config/claude-for-legal/commercial-legal/CLAUDE.md` against three things: the contract's dollar value, the presence of any critical issues, and automatic-escalation triggers such as unlimited liability or IP assignment. The result goes into an "Approval routing" block that names the person or role whose approval is required, with the reason, and any business owner sign-off on a specific commercial term. The block ends with a recommended next step, which is one of three: send redlines to the counterparty, escalate to the GC (general counsel) before responding, or get business input on a commercial term before legal responds.